A tattoo studio and a tax preparer both used the same small-business site tool, and both received Roboto text over a purple gradient. The tool's developer wants Claude Sonnet 5 to stop producing the generic look that users call "AI slop."

A short directive in the system prompt steers the model away from it:

```text
<frontend_aesthetics>
NEVER use generic AI-generated aesthetics like overused font families (Inter, Roboto, Arial, system fonts), cliched color schemes (particularly purple gradients on white or dark backgrounds), predictable layouts and component patterns, and cookie-cutter design that lacks context-specific character. Use unique fonts, cohesive colors and themes, and animations for effects and micro-interactions.
</frontend_aesthetics>
```

The first sentence bans four things: overused fonts, cliched color schemes, predictable layouts and components, and design with no context-specific character. The second names what Claude Sonnet 5 should use instead: unique fonts, cohesive colors and themes, and animations for effects and micro-interactions.